**Rewriting text with `prompt.submit`**

`prompt.submit` is the event a Claude Code mod handles to rewrite a prompt. The hook reads the prompt from `e.text` and returns `next({ ...e, text: newText })`, passing a modified copy of the event to the next handler. This applies to a prompt typed as plain text, and the transcript and prompt history both show the new text. In JavaScript:

```javascript
on('prompt.submit', async ($, e, next) => {
  return next({ ...e, text: e.text.trim() })
})
```